A freight logistics company runs all of its software in its own data center. Its engineers want an autonomous agent that reconciles shipping manifests, and they have started writing a home-made agent loop because they assume a managed product can only run at the vendor.

Self-hosted Claude Managed Agents fits this case. It is Claude Managed Agents running on your own infrastructure, which can be an on-premise data center or a cloud account. The company hosts two things: the service (the API, the agent loop, and the storage for agents, sessions, and session history) and the sandboxes (isolated workspaces where the agent's tools run commands and work on files). The model itself runs at Anthropic or at a provider that the company chooses.

Access is by request. To get it, the engineers contact their Anthropic account team.